Casting `ctx.options.body` in a middleware straight to its generated type, without checking it at runtime, is not a reportable finding in code review for the Anthropic SDK for TypeScript. Neither is anything that an application is able to do to its own telemetry, credentials or process. Both appear under "Don't report these" headings in REVIEW.md of the anthropic-sdk-typescript repository.